Who delivers the model gateway key's variable to a self-hosted Claude Managed Agents server on the `gateway` provider? With the Compose stack, the operator does, by passing the variable to the server. With Kubernetes, the server chart does, once the key is stored under the name that the `env` setting gives. The chart takes it from the Secret called `cma-server-upstream`, or from that Secret's other name when the server values file has `earlierNames: true`.